The cookbook-audit skill in the anthropics/claude-cookbooks repository checks a notebook's code and its output. Under Code Quality, it looks for no hardcoded API keys, meaningful variable names, and comments that explain "why" rather than "what". Under Output Management, it expects no verbose debug output and wants relevant API responses to be shown. Stack traces are acceptable only when the notebook is demonstrating error handling.